`CLAUDE.md` in Anthropic's On-Call Kit sets out the division of labor between Claude and people, which the kit's README describes as "fixed and non-negotiable". Claude gathers evidence, proposes, verifies and communicates. Humans decide what to mitigate and when. A human, or gated automation, deploys the fix. Incident records are always opened by a human, and humans always close incidents.